**We turned on Check files org-wide, so Claude in Chrome and Claude Tag are screened now too, I take it?**

Don't assume so. File checks, the Claude Enterprise beta that sends upload details to your AI security server, cover some uploads in chats and projects on claude.ai. Other products and screens aren't checked, or aren't always checked:

- Claude in Chrome and Claude Tag
- Claude Code and Cowork
- cloud sessions, including a chat that continues as one
- the Files API
- the new version of projects

One related case is covered: project documents that Claude Code or Cowork writes on a member's computer while signed in with the member's account.